Monday's stand-up at a solar-panel installer ends with a request: list what could go wrong before anyone touches the trial-era link between claude.ai and the job-scheduling server. That link is a research preview MCP tunnel in Claude Enterprise, and it keeps working, so the team has time for four checks before it follows any migration path:

1. **Access.** The tunnel's page in **Organization settings > Tunnels** shows a **Beta** badge or a **Beta token** if the organization has access. With neither, ask the Anthropic account team.
2. **Tunnels API key.** If the install used one, an Owner or Primary Owner revokes it first.
3. **IP allowlist.** It applies to connect tokens, so an install that uses one needs an entry.
4. **Beta token.** On release 3.0.0 or later, leave it unrotated for an upgrade, because rotation disconnects the tunnel clients that use it.